**Hey, I assumed every permission in Anthropic's verify policy was something the setup test was actively using. True?**

Not for five of the nine statements. The `anthropic-verify` policy belongs to the role for "Test setup" and later checks in the Amazon S3 Terraform for Enterprise Frontier Safeguards (EFS) on Claude Platform.

Comments mark `ReadInventoryManifests`, `ListInventoryReports`, `ReadBucketTags`, `ReadIntelligentTieringConfiguration` and `DescribeBucketKey` as calls that Anthropic did not make when the file was written. They are granted so that a later use needs no update.

The other four carry no such note: `ProbeUnderVerifyPrefix`, `ListVerifyVersions`, `ReadBucketConfiguration` and `EncryptAndDecryptThroughS3`.

The published copy is for review only, and your customer runs only the file from the **Connect storage** dialog box.